**Where a teammate's skills come from**

Project and user settings are the source of skills for a teammate in a Claude Code agent team, even when that teammate was spawned from a subagent definition that lists skills of its own. Switching between in-process and split-pane display doesn't change this. The part of the definition that Claude Code leaves unapplied is its `skills` field. Agent teams, where a lead session coordinates independent Claude Code instances, are experimental and require `CLAUDE_CODE_EXPERIMENTAL_AGENT_TEAMS=1`.